Sofia's pull request shows that Claude's review timed out, and she is about to push an empty commit to try again. That workaround isn't needed.

Code Review, the managed service that reviews GitHub pull requests, lets her click **Re-run** on the **Claude Code Review** check run. **Re-run** runs the review again after it fails or times out. It also works after a push where Code Review kept the earlier result instead of reviewing again. One limit applies: **Re-run** works only on pull requests from a branch in the same repository, so on a pull request from a fork she would comment `@claude review`.

Sofia can also read the check run's summary before clicking. A review whose session was interrupted is retried once automatically, and the summary says when that retry is happening.